**Our UI shows a frozen spinner for minutes whenever Claude drafts a long document through one of our tools. Is there an API feature aimed at this?**

Yes, it's called eager input streaming. By default the Claude API buffers and validates each tool-input parameter before streaming any of it, so a big argument produces a long silence. You switch the buffering off tool by tool by adding `eager_input_streaming: true` to the definition of a user-defined tool on a streamed request. Fragments of the argument then arrive as Claude generates them.

The price is the validation guarantee: the API no longer validates that tool's input, so your client must be able to handle invalid JSON. One exception applies on Claude Opus 5.6 and Claude Sonnet 5.6, where a tool that also sets `strict: true` is still checked.